An IT administrator is asked to approve a new connector for the customer experience team. Her concern is practical: could a careless request in Claude wipe a call record, edit a transcript, or ship a large batch of conversations somewhere else?

For InfiniteWatch MCP, the marketplace listing states that the connector is read-only. It retrieves and analyzes data that already exists in InfiniteWatch. It cannot create, modify or delete customer interaction data, it cannot perform bulk exports, and it cannot send customer interaction data.

That covers each scenario she raised. Deleting a record and editing one both fall outside what the connector can do, and so do bulk exporting and sending. The team's work through it is limited to retrieving existing interactions and analyzing them.